**Q: Was any sample code planned for the `offline_access` handling in MCP, or is everyone writing it from scratch?**

SEP-2207, the Final Model Context Protocol (MCP) proposal on refresh tokens created on 2026-02-04, stated that reference implementations would be provided in the official MCP SDKs. It listed four items. The TypeScript SDK and the Python SDK would each get client-side handling of the `offline_access` scope, which lets a client explicitly request a refresh token. An Authorization Server example would demonstrate client capability checking. A client conformance test would allow easy validation of SDK implementations. The proposal said links would be added once it was accepted, but its text includes none, so it records the plan and does not confirm what has shipped.